**Q: Can I enforce a download limit by profile without wiping out the Claude Desktop configuration that users applied themselves?**

You can, provided the profile contains only app-behavior keys, with no inference provider or bootstrap key. A profile like that gives its `remoteFileDownloads` value precedence over values from the Enterprise Admin Console, a bootstrap server, and the in-app configuration window, while the user's or the console's configuration stays in place. Make it machine-scoped so users can't edit it.

Update to Claude Desktop 5.1231.0 or later beforehand, since on earlier Windows and Linux versions a profile with this key can turn off other settings. Expect the profile also to change how WSL sessions and shell commands in Code sessions work. The key covers downloads from SSH hosts and WSL Code sessions.